**Q: I'm new to Claude and tend to lose track of time in long chats. Can it nudge me to step away, and do I have to use that if I don't want to?**

Claude has break reminders and quiet hours that you can set, and both are optional, so using them is your choice. The Claude changelog announced them on July 9, 2026, in the same entry that introduced Reflect, a beta recap that appears once a month at Settings > Wellbeing > Reflect and shows your topics, busiest day, and working patterns. That changelog entry is listed for individual accounts.